Holding a new gadget and an empty mind, a logistics analyst at Code w/ Claude 2026 could not think of anything to ask for. The event's Makers Station page offered three suggestions for the M5Stack Cardputer, the device used in its "Build with Claude" activity:

- a magic 8-ball that answers when it is shaken
- a pocket weather report
- a pixel pet that wiggles while Claude is thinking

These were posed as example prompts, so the analyst could pick any one and tell Claude to build it. In the activity, Claude wrote the code and flashed it, that is, loaded it onto the Cardputer. Asking for the magic 8-ball, for instance, meant describing to Claude Code a toy that gives an answer after a shake.